**Fixing `Could not move the new copy of this plugin version into <path>`**

`Could not move the new copy of this plugin version into <path>` is a Claude Code plugin install error with two fixes. First, close other Claude Code sessions, editors, and terminals that are using the plugin's folder under `~/.claude/plugins/cache`, and then rerun the install. Second, if the message tells you to check the plugin cache folder's permissions, restore your write permission on the folder it names, free disk space, and install again.